**Q: I've been reading through Claude Commerce Agents and I assumed the shopping agent's discovery flow is meant to be a long consultative chat, lots of back and forth until it really understands the shopper. Is that the aim?**

No, the stated aim points the other way. The `search-discovery` skill of the shopping agent in Anthropic's `anthropics/commerce-agents` repository opens with this goal: "Turn the need the customer described into a few options and a recommendation, in as few turns as the request allows."

Two things are specified there. The output is a small set of options together with a recommendation, and the number of conversational turns should be the fewest the request permits. The skill's other rules fit that goal: the agent searches by default, and it asks first only when the search cannot be run without a missing fact.